Consecutive points on one side of the centre, a sustained trend and points beyond two sigma are the standard run rules for reading a control chart. Claude is told to apply them, and to name the one that triggered, instead of hunting only for out-of-limit points. The chart in question covers both the run under investigation and earlier runs, showing the measured characteristic against control limits that were computed. Anthropic's Claude for Manufacturing plugin specifies this procedure as the statistical process control (SPC) drift check of its root-cause-capa skill.